To bring a second Google Cloud project onto Claude Models on Google Cloud (Anthropic managed), go through the docs' "Set up your account" steps again inside that project, but start from step 2. The reason for the later starting point is that the Google Cloud Marketplace subscription is made a single time and is already in place from the first project.